On a freshly set up laptop, a data science student has finished a notebook on giving Claude domain-specific knowledge and wonders what else he must install before he can test the results. The Retrieval Augmented Generation (RAG) cookbook in Anthropic's claude-cookbooks repository runs its evaluations with a tool called Promptfoo, and using Promptfoo requires node.js and npm on the system.

Once those two are in place, there are two ways to get Promptfoo: install it using npm, or run it directly using npx. The cookbook's evaluation guide takes the second route, so its Promptfoo commands begin with `npx promptfoo@latest`. The command that opens the results viewer is one example:

```
npx promptfoo@latest view
```

The student therefore needs node.js and npm, and he can follow the cookbook without installing Promptfoo through npm.